Logs of `response.usage`, recorded once per request by the application itself, are the first evidence to ask for when ranking ways to lower Claude API spend. One representative day is enough to start. From that sample, three quantities become measurements rather than guesses: the prompt cache hit rate, the division between input and output tokens, and the tokens spent on thinking. Reading an existing log costs nothing in API charges, and its availability decides which unit the savings estimates can be quoted in.